# Retrospective (illustrative): the MCP tunnel upgrade that verified the wrong release

In this invented scenario, a team upgrading its Claude Enterprise MCP tunnel on Docker Compose looked up digests by browsing the registry. Every check passed, and a reviewer noticed only afterward that the digests belonged to an earlier release.

**Why nothing failed.** Older signed releases also pass the signature check, so a pass says nothing about whether a release is current.

**What the team did right.** It ran cosign 3 against all three signed artifacts, the Helm chart included. Docker, Helm and Argo CD don't check these signatures, so the check is needed before each install or upgrade.

```bash
(
  set -- \
    --certificate-identity-regexp '^https://github\.com/anthropics/(mcp-gateway|tunnel)/\.github/workflows/publish\.yml@refs/heads/main$' \
    --certificate-oidc-issuer https://token.actions.githubusercontent.com
  for REF in \
    us-docker.pkg.dev/anthropic-public-registry/charts/tunnel@<chart-digest> \
    us-docker.pkg.dev/anthropic-public-registry/images/tunnel-gateway@<gateway-digest> \
    us-docker.pkg.dev/anthropic-public-registry/images/tunnel-client@<client-digest>
  do
    cosign verify "$@" "$REF" > /dev/null &&
      cosign verify-attestation --type slsaprovenance1 "$@" "$REF" > /dev/null &&
      echo "Verified $REF" || exit 1
  done
)
```

For each artifact, the script checks the signature and then the provenance, prints a `Verified` line when both succeed, and stops at the first failure.

**Actions.**

1. Copy the chart version and the three digests, each beginning `sha256:`, from the MCP tunnel releases page and never from the registry.
2. Look on that page for a new `--certificate-identity-regexp` value, which appears there if the signing identity changes.
3. Count the `Verified` lines. With fewer than three, the release is not deployed.
4. With three, deploy by those same digests. A team that uses a private registry copies the verified release into it.